Darnell, the IT lead at a furniture retailer on Claude Enterprise, is about to move employees' personal Claude accounts into the company workspace. He wants to see who will be affected before committing, and he has started drafting an email to tell each person.

Domain claiming, on Enterprise plans only, covers both steps. When Darnell enables domain capture, the setting that allows no non-Enterprise accounts on the verified domain, a flow shows him the migration impact:

- a preview of all affected accounts, with CSV export
- which accounts are in the identity provider (IdP) and which aren't
- warnings about any potential issues

Once he confirms, all affected accounts are notified immediately, both by email and through an in-product banner. Anything Darnell wants staff to hear from him first should go out before he confirms. He should also read the preview carefully, since domain capture can't be reversed once enabled.